Lukas builds internal tools for a trade publisher. His first attempt at a report generator sends Claude one enormous request: read the interview transcripts, find the themes, choose quotes, write the article and suggest a headline. He knows every stage the job involves, yet it all sits in a single block of instructions.

A workflow, which is a predefined series of calls to Claude for a known problem, fits this job. The key idea in designing one is to break a big task into much smaller, more specific subtasks. Lukas splits his request so that one call to Claude finds themes, another selects quotes, a third drafts the article and a final one proposes the headline. Each call now has a narrow job, and his application runs them in the order that he has set.